**A past retirement date on a deprecated Claude model**

Suppose a script lists models through the Claude API (`GET /v1/models`) and finds a `deprecated` model whose scheduled retirement date, `retires_at`, lies in the past. Treating that model as gone would be a mistake: the elapsed date shows that retirement is overdue, and nothing more. Comparing `retires_at` with today's date therefore cannot establish whether a model has been retired. The reliable check is the model's stage field, `lifecycle`, which reads `retired` once the model is no longer available for use.